Profile instructions, project instructions and skills each answer a different need in Claude. Profile instructions, meaning the Instructions for Claude setting, are for account-wide settings that affect all interactions with Claude. Project instructions are for specific guidance or context tied to a particular project. Skills are for customizing how Claude formats and delivers its responses.